**Can my Rust service use the AWS credentials already on the machine to call Claude?**

*We run on AWS and I'd rather not pass keys around in code. How do I build the Bedrock client?*

Yes. The Anthropic Rust SDK has an `anthropic::platforms::bedrock` module for Amazon Bedrock's `bedrock-runtime` endpoint. Its `bedrock::ClientBuilder::from_env()` relies on the default AWS credential providers, for example `~/.aws/credentials` or the `AWS_ACCESS_KEY_ID` and `AWS_SECRET_ACCESS_KEY` variables. Chain `.region("us-west-2")` and `.build()?`, assemble params with `MessageCreateParams::builder()`, and send them with `client.messages().create(params).await?`.

```rust
use anthropic::{
    platforms::bedrock,
    types::messages::{MessageCreateParams, MessageParam},
};

#[tokio::main]
async fn main() -> anthropic::Result<()> {
    let client = bedrock::ClientBuilder::from_env()
        .region("us-west-2")
        // Required for models numbered 4.6 or lower
        .default_header("anthropic-version", "bedrock-2023-05-31")
        .build()?;

    let params = MessageCreateParams::builder()
        .model("global.anthropic.claude-opus-4-6-v1")
        .max_tokens(256)
        .messages([MessageParam::user("Hello, world")])
        .build();
    let message = client.messages().create(params).await?;
    println!("{}", message.text());
    Ok(())
}
```

The `default_header` line is there because the example model is numbered 4.6.